**Where tmux works best for split-pane teammates**

Not every operating system handles `tmux` equally well: some have known limitations, and macOS is where it traditionally performs best. This matters for Claude Code's experimental agent teams, because `tmux` is one of the two tools that can give every teammate (a separate Claude Code session directed by the lead) its own split pane. The recommended way to enter it is from iTerm2, by running `tmux -CC`.